# Credentials and network restrictions in MCP tunnel setup

The setup component of an MCP tunnel for Claude Enterprise runs with a setup token, which belongs to one tunnel. A rejected setup request can come from the credential, or from the network path and the organization's restrictions. The status and its message together tell the causes apart.

## The credential

A connect token or a Developer API key can't stand in for a setup token. Supplying one of them, or a setup token that is no longer valid, produces a 401. The message `it has no credential` also requires running setup with a new token. A 403 with `Permission denied` has that fix too: another API key was stored, or the plan or compliance configuration rules out tunnels. A 404 with `Tunnel not found` points to the token only when the configured tunnel ID matches the tunnel's page, which means the token was created for another tunnel. If the IDs differ, the ID is what needs correcting.

## The path

A forward proxy that strips the `anthropic-beta` header can explain both a 401 and a 404 whose message isn't `Tunnel not found`. For a 401, inspect the proxy before replacing the token. For such a 404, also use images that passed release verification. A 403 with another message, apart from `Tunnel management API is not enabled`, which goes to the Anthropic account team, isn't helped by a new token. Check each restriction in use, such as the IP allowlist and Tenant Restrictions.

## When no new token is available

Setup tokens and connect tokens follow the organization's setting for allowing new API keys. With that setting off, claude.ai shows "Creating tunnel tokens is turned off for this organization", and the account team can explain how to allow new keys. Existing tokens stay valid until expiry, so the request should precede a connect token's expiry.